**Incident Review: A Library Renewal That Should Have Been Rejected**

*Background.* A public library runs a chat assistant on the Claude API. It gives Claude a user-defined tool, `renew_loan`, which is a function described by a name, a description and a JSON Schema for its inputs. Claude produces the input for a call, and the library's Python handler executes it.

*What happened.* A patron mistyped a loan number. The handler passed the generated input directly to the circulation database, crashed on the unknown record, and sent Claude the single word `failed`. With nothing more to go on, Claude had no basis for asking the patron to check the number.

*First fix: check before acting.* Inputs from a tool call should always be validated before execution. The handler now confirms that the loan exists before it writes anything.

*Second fix: explain the failure.* Errors should be handled gracefully, with a message informative enough for Claude to adapt.

```python
def renew_loan(tool_input, loans):
    loan_id = tool_input.get("loan_id")
    if loan_id not in loans:
        return f"No loan found with id {loan_id!r}. Ask the patron to check the number on the receipt."
    if loans[loan_id].renewals_left == 0:
        return "This loan has no renewals left. The item must be returned."
    return loans[loan_id].renew()
```

Each returned string names the problem and points to a next step.

*Third fix: widen the testing.* The team had tried only one conversation, a correct renewal, and assumed the rest would work. Correct tool use has to be verified across various scenarios, so the suite now includes a mistyped number, an exhausted loan and a question about opening hours that calls for no renewal at all.